`max_jwt_lifetime_seconds` on an Anthropic federation issuer sets the longest token lifetime that the issuer accepts in a Workload Identity Federation exchange. Its default is 1 hour, and Azure managed identity workloads need `86400`. Azure issues their tokens with up to 24 hours between `iat` and `exp`, caches each resource's token for that window, and provides no way to force an early refresh. Under the default, the Claude API exchange fails with an opaque `401` `authentication_error` whose message is `Authentication failed`.

```json
{ "max_jwt_lifetime_seconds": 86400 }
```